**Q: My manager thinks we must go subscribe to something in the Azure Marketplace as a separate chore before we can deploy Claude in Microsoft Foundry. True?**

The subscription is part of the deployment flow, so there is no separate chore to schedule. Claude usage in Microsoft Foundry is paid for through the Azure Marketplace, and the portal handles the sign-up during your first Claude deployment. In the new Foundry portal, after you select **Deploy** on the model card, that first deployment asks you to do three things:

1. Review the Azure Marketplace terms.
2. Select an industry.
3. Select **Agree and Proceed**.

The last click accepts the terms and subscribes you to the Azure Marketplace offer. From there you continue with the deployment name, model version and region scope.